A price-checking agent for a used-book dealer browses marketplace listings. Its developer can't remember which options go at the top of the browser entry and which go on individual actions.

For the Claude Messages API client toolsets `browser_toolset_20260801` and `computer_toolset_20260801`, where one entry declares a fixed set of member tools, the two placements are opposite. `cache_control`, the prompt-cache breakpoint, sits on the entry and never inside a member's config:

```json
{
  "type": "browser_toolset_20260801",
  "configs": {
    "javascript_exec": { "enabled": true }
  },
  "cache_control": { "type": "ephemeral" }
}
```

`defer_loading`, which loads a tool on demand through tool search, is set per member inside `configs`. Every enabled member needs the same value. Entry-level or mixed values are rejected with an `invalid_request_error`. When the members defer, move `cache_control` to a non-deferred tool and declare a non-deferred tool search tool in the request.